A localization manager handles marketing copy, interface labels and support articles in a dozen languages. She doubts that one model is best at all of it, and she does not want to choose a model by hand for every job.

Lokalise, a localization platform, addresses this with its AI orchestration platform. According to the Lokalise case study on claude.com, the platform compares translations from multiple large language models and selects the best one. The selection depends on factors like the language pair (the combination of source and target language), the content type and any additional context provided.

Lokalise integrated Claude 3.5 Sonnet into this orchestration platform, with Claude as one of five engines. For the manager, that means a translation of an interface label is chosen from several models' candidates.